**Our company buys everything through Google Cloud. If we run Claude there, is it Google or Anthropic that actually operates it?**

Either one, depending on the offering you pick. A Google Cloud project can use Claude in two ways, and the operator is right in each name. With Claude Models on Google Cloud (Anthropic managed), Anthropic operates the Claude API and you reach it through your Google Cloud project. With Claude Models on Google Cloud (Google managed), Google operates the Claude models as part of Google Cloud's Agent Platform. The two differ in endpoints, request format, SDK client, IAM roles and who manages rate limits, so settle which one you mean before writing integration code.